**Do I have to deliver the Train the Trainer workshop word for word, or can I change it for my school?**

You are expected to change it. The AI Fluency for pK-12 Train the Trainer kit from Claude Academy, meaning the deck, the facilitator guide and the learner workbook, is built for you to carry back to your own building and adjust to the room you're working with. The aim is that you guide your colleagues through the 4D Framework, the framework the workshop covers, and that you do it in your own voice. Treat the three pieces as material to adapt for your colleagues.